**Opus 4.5, Sonnet 4.5, Haiku 4.5: three tiers, so three different tool prompt sizes, I take it?**

All three match. Claude Opus 4.5, Claude Sonnet 4.5 and Claude Haiku 4.5 each add 496 tokens of tool use system prompt with `tool_choice` of `auto` or `none`, and 588 tokens with `any` or `tool`. The Claude API includes this prompt automatically when a request uses `tools`, and the counts assume at least one tool. They leave out tool definitions and `tool_use` or `tool_result` blocks. Availability is where the three differ: Claude Sonnet 4.5 is retired, except on Amazon Bedrock (bedrock-runtime), so confirm your platform before planning around that model.